Shutting down a Docker Compose install of a Claude Enterprise MCP tunnel involves the containers, the host's schedule and possibly extra projects. If the install has a daily renewal, remove it from the schedule. To find further projects from the same deployment directory, check `docker compose ls -a`; each one shown is stopped with the same command, adding `-p <name>` after both occurrences of `docker compose`. The command itself, which stops the tunnel client and removes the containers, is:

```bash
docker compose stop tunnel-client && docker compose down
```